**My research agent both searches and fetches a lot. Which of those shows up in the session's list cost?**

Search does. On a Claude Managed Agents session (beta), `usage.server_tool_use` counts server-executed tool requests for pricing purposes:

```json
"server_tool_use": {
  "web_search_requests": 3,
  "web_fetch_requests": 0
}
```

Each request counted in `web_search_requests` is priced into the session's list cost, its consumption at public list rates, so the three searches here each contribute. Web fetch has no per-request charge and isn't metered, which is why `web_fetch_requests` reads `0`. Treat that zero as a pricing fact only: it says nothing about how many fetches your agent actually made.